Priya's API credit balance refilled itself during a heavy week of coding, and she searched through Claude Code for a switch to stop the automatic purchases. She found none.

The feature responsible is auto-reload, an optional setting that automatically adds API credits when the balance runs low. It belongs to Claude Console, a system separate from Claude Code, and is managed within the Console account. Priya opens her Console Billing settings, checks the auto-reload status, and adjusts it there to avoid automatic credit purchases.

For a Pro, Max, or Ultra subscriber working in Claude Code, auto-reload applies only after they have chosen to use API credits. Priya had accepted that option when she reached her plan's limits, which is why the refill happened. That usage is billed at standard API rates.